**`availableModels` entries and `@` dates on Google Cloud's Agent Platform**

An `availableModels` allowlist entry in Claude Code must include the date whenever the model ID requested on Google Cloud's Agent Platform carries an `@` date. For a request to `claude-sonnet-4-5@20250929`, the bare entry `claude-sonnet-4-5` doesn't match, and neither `availableModelsMatch` setting changes that. The entry needs the `@20250929` part as well. Sonnet 4.5 itself has retired on Agent Platform, so that ID only illustrates the format.